**Q: So once I connect Claude for small business, it submits payroll and handles my filings for me?**

No on both counts. In Claude for small business, payroll is prepared and set up for you to submit, and Anthropic states that Claude doesn't file anything for you. Claude's role is to draft and prepare work. The controls stay with the owner: you choose which tools Claude connects to and how often it asks for approval. The permissions you've already set in each tool continue to apply as well. Preparing payroll is one of the listed workflows, but the submission itself is yours to make.